**Claude says it's on, yet replies are no quicker**

Amara, a recruiter, uses Claude in a Slack thread to tidy up job descriptions, and the thread runs on Sonnet. She sent `@Claude !fast` and got a short reply:

```text
Fast mode is on for this thread.
```

The answers since then arrive at the usual pace.

The clue is what the reply leaves out. In Claude Tag (Claude working in Slack), fast mode gives faster output at a higher cost per token and runs on Opus models. A session on another model, such as Sonnet, is normally switched to Opus, and the confirmation names the new model. When the session was on a non-Opus model and the reply has only that one sentence, Claude couldn't switch the model. The session keeps its model, and replies on it stay at standard speed. One cause is that no Opus model is among the models Amara can use.